# Worked example: setting up the Linear bridge over leftovers from an older run

Suppose a developer used earlier versions of the Linear × Claude Managed Agents bridge and now sets up the quickstart in anthropics/claude-quickstarts, which posts a Claude Managed Agent's replies into Linear issues.

**Fresh tunnel.** She runs `cp .env.example .env`, starts `ngrok http 3000` (`cloudflared tunnel` would also work), and saves the public URL as `BASE_URL` in `.env`, since the remaining steps build on it.

**A 409 from `ant apply`.** `ant apply agents environments` fails on the environment. Names are unique per workspace, and `quickstart-linear-assistant-env` already exists; an earlier run of the old `agents/setup.sh` is the usual origin. Because the environment comes first, no agent was created, and `ant apply` can't adopt what exists. She could change `name` in `environments/linear-assistant.yaml` and rerun the command. She chooses to reuse the environment: she deletes that YAML file, puts the environment's ID in `.env` as `CLAUDE_ENVIRONMENT_ID`, and runs:

```bash
ant apply agents
```

**A refused start.** `bun run dev` stops with `FATAL: … .linear-tokens.json is not valid`. The file is corrupt, and the bridge won't read it as empty, because that would let any Linear workspace install. Fixing the JSON is one option; she deletes the file, restarts, and reinstalls at `/oauth/authorize`.

**An outdated answer.** The agent replies with an old prompt. She reads the startup line `Using agent ... (from ...)`. Had it said `from CLAUDE_AGENT_ID`, the bridge would have lacked a `claude-lock.json` entry and been using an ID from `.env`, where older setups wrote them; the cure is running `ant apply agents environments` in that directory or deleting the stale lines. She also finds a `.env.local` from the cookbook version of the bridge. Bun loads `.env.local` over `.env`, so she deletes it.